**80+ chains and 135+ networks in Claude**

More than 80 chains and more than 135 networks: that is the reach, written as "80+ chains and 135+ networks", that one Claude marketplace listing claims for managing blockchain endpoints. The same listing says natural language is also enough to monitor logs and usage, set up rate limits and security controls, and handle billing visibility. These claims describe the QuickNode connector for Claude.